Planning for Agent Skills means choosing which work deserves a packaged set of instructions for Claude. An enterprise looks for workflows that are repetitive, that are error-prone, or that require specialized knowledge. It then maps those workflows to organizational roles and determines which are candidates for Skills. This is the first stage of the lifecycle, ahead of create and review, test, deploy, monitor, and iterate or deprecate.